claude.ai is where organization owners and Claude Tag admins can create a Claude Tag Bundle, the named set of access that lets Claude work with a team's tools in a Slack channel or workspace. It is also the only place where a Bundle can be deleted. The Claude Tag API, which is in beta and restricted to Claude Enterprise organizations, does not delete Bundles.